The announcement template in the Claude Enterprise end-user rollout kit tells employees that chat and Cowork are becoming one Claude. It comes in two forms: an email, and a shorter message for an internal messaging tool. The email's timing line reads "[Pilot group or team] starts on [date]. Everyone else follows on [date]." The admin fills in one start date for the pilot group or team and a later date for the rest of the organization.